A developer of a travel-itinerary planner wants long itineraries to stream to the screen as Claude writes them into a tool call. She has started hand-writing checks at the top of every tool function, afraid that a broken argument will reach her database.

Her concern is valid: `eager_input_streaming` makes the Claude API skip buffering and validation of tool input. Two helpers for the SDK tool runner (beta) already do the check, though. TypeScript `betaZodTool` validates the parsed input with its Zod schema, and Python `@beta_tool` does so on a function with typed parameters. Neither calls `run`, the tool's implementation, on input that fails.

```python
@beta_tool(eager_input_streaming=True)
def save_itinerary(city: str, body: str):
    ...
```

The Python protection depends on the parameters being typed. TypeScript `betaTool()` does not share the guarantee and hands `run` whatever was parsed. JSON that cannot be parsed at all still raises from the runner's iteration.